The finance lead at a grant-writing service blocks any model change that might raise costs or shrink limits. The service drafts proposals on Claude Opus 5.5, now a legacy model, and an engineer wants approval to try the current Opus model.

A side-by-side comparison gives her a simple case. Claude Opus 5.6 and Claude Opus 5.5 both have a 1M-token context window and a 128K maximum output. Both cost $4 per million input tokens and $20 per million output tokens. Both have adaptive thinking always on, meaning the model decides how much to think, and both default to `medium` effort on the Claude API.

Among those headline specifications, the difference is the reliable knowledge cutoff: October 2026 for Claude Opus 5.6, against June 2026 for Claude Opus 5.5. Anthropic's migration guide covers what else changes between them.